`input_transformations` is a field of the Claude API response that relates to preserved thinking, the feature that determines which thinking blocks from earlier turns a supported Claude model can use. It lists thinking blocks that the API dropped or let through. A developer who sends earlier assistant turns back can read this field to learn how the API treated the thinking blocks it names.